A platform lead wants to know what kinds of shell commands Claude Code runs for her team: mostly version control, or mostly package installs? Her draft plan is to collect every command string and classify it with regular expressions.

Claude Code v2.1.268 or later already classifies Bash tool calls in its OpenTelemetry traces (beta). The `claude_code.tool` span carries `bash_command_class`, a category from a fixed list such as `vcs` or `package_manager`, and `bash_argv0`, the program name such as `git`. Both describe the command's first program after skipping wrappers such as `sudo`, so `sudo git pull` is reported with `bash_argv0` set to `git`. A program outside the fixed list shows up as `other` in both attributes. When the command line can't be parsed, `bash_command_class` is `unparsed`. Since only the first program counts, later programs on the same line aren't described by these two attributes.